**hello-world-v2 in anthropics/claude-agent-sdk-demos**

hello-world-v2 is an example in the anthropics/claude-agent-sdk-demos repository. It demonstrates the V2 Session API of the Claude Agent SDK in TypeScript. The functions of that API all carry the `unstable_v2_` prefix, which is written as the pattern `unstable_v2_*`. Three of them appear in the example: `unstable_v2_createSession` for creating a session, `unstable_v2_resumeSession` for resuming one, and `unstable_v2_prompt` for a one-shot call that returns its result directly.